**Keeping the booking function in-house**

A climbing gym's assistant reserves class spots by calling a function in the gym's own scheduling system. The developer wants to retire his request loop, yet that function has to keep running in his code. He is unsure how a hosted agent would ask for it.

Claude Managed Agents (beta) handles this with custom tools. He declares the booking tool with JSON Schema, as a `{"type": "custom", ...}` entry on the agent. His client still runs it, but the trigger changes. In a Messages API loop he scanned each response for `tool_use` blocks between requests. With Managed Agents he watches the session's event stream and runs the function when an `agent.custom_tool_use` event arrives. The client then replies with a `user.custom_tool_result` event. Built-in tools need no such handling, since they run automatically in the session sandbox.